**Sample Status Update: Reporting a Round With No Content Change**

In the `/claude-api hillclimb` workflow, a Claude-powered app is tuned against a fixed eval whose cases are divided into a train split, read while iterating, and a test split, which yields the headline result. The message below shows how a stalled loop can be reported. Its round numbers and counts are invented for illustration.

> Rounds 5, 6 and 7 each made a change that should have helped, and none lifted the test score out of the noise band. I used round 8 to categorize instead of editing. A new analyzer subagent read all 15 remaining train failures. Eleven of the 15 aren't artifact gaps: five are harness errors, four are structural and two are grader disagreements. The counts are in `v8/change.md`. Next I'll fix the harness, reorganize the unreached content and correct the rubric; a content round will target only the other four cases.

**The trigger.** Two or three consecutive flat rounds are the cue to stop. By then the leftovers often stem from the grader, the harness, structure or variance.

**The reader.** The analyzer is freshly spawned and isolated in the same way as the usual per-round analyzer. It covers every remaining train failure and reads far enough into each transcript to name the cause.

**The record.** Bucket counts occupy `vN/change.md`, where a content diff would otherwise go, and each cluster then receives its own fix.

**The harness cases.** These ended in an auth failure, timeout, rate limit or environment setup error before any scorable output existed. They stay out of the denominator until the harness is repaired.